**One engineer switched to signing in to Claude Code without an API key. Does her usage lose her name in our Claude Console reports?**

It keeps her name. In the Usage and Cost Analytics API (beta), the `actor` dimension says who a request is attributed to. For Claude Code used with a member's Claude Console account, the `actor` is that member under every sign-in method.

The field that changes is `api_key_id`. When Claude Code creates an API key at sign-in, `api_key_id` holds that key's ID, and the key lives in the Claude Code workspace. After a sign-in without an API key, `api_key_id` is `null`. Grouping with `group_by[]=actor` therefore attributes her usage to her both before and after the switch.